**`/schedule` in Claude Code now says "cloud scheduled task" and I don't see the word "routine". I assume `/routines` has been removed?**

It hasn't been removed; `/routines` still works. What Claude Code 2.1.332 changed is the wording. Three places now say "cloud scheduled task" where they used to say "routine" or "cloud schedule": the `/schedule` command, permission prompts, and the cloud offer shown by `/loop`. If you are used to typing `/routines`, you can keep doing so on 2.1.332 even though those three places use the newer term.